**Q: So I pointed Claude Code at our company's LLM gateway, ran a test prompt, and it's just sitting there. No error, no output, nothing. How long should I give it?**

Don't wait for it. When `ANTHROPIC_BASE_URL` (the variable holding the gateway address) is wrong or unreachable, Claude Code retries the connection with backoff, and several minutes can pass with no output before an error appears.

Open the gateway's log while the command appears to hang. If no request has arrived, `ANTHROPIC_BASE_URL` isn't pointing at the gateway. Correct the address in the terminal you're testing from and run the prompt again:

```bash
export ANTHROPIC_BASE_URL=https://llm-gateway.example.com
claude -p "Reply with one word: connected"
```